A collector hostname that resolves to a private-network, loopback, link-local or cloud-metadata address gets no connection from the Claude API, and the delivery is retried only a bounded number of times. A hostname that DNS reports as nonexistent or without an address falls in the same category. A DNS lookup that times out or meets a server failure does not, as it counts as temporary. For beta telemetry destinations, the category is called an invalid address, the term behind the disabled reason `invalid_address`.